Samira is a recruiter who meets many people at job fairs. Her developer is adding two features to her Zoom tool: a view of the people she already has as chat contacts, and a button that invites someone new.

These fall under separate classic OAuth scopes, as listed by the Zoom plugin in Anthropic's knowledge-work-plugins repository. The scope `chat_contact:read`, described as "View current user's team chat contact information", covers two APIs: Get user's contact details and List user's contacts. The scopes `chat_contact:write` and `chat_contact:write:admin` each cover exactly one API, Send new contact invitation.

Neither write scope lists the two viewing calls, so the developer needs one scope per feature. The contact view relies on `chat_contact:read`, and the invite button relies on a write scope such as `chat_contact:write`.